Next quarter's budget is due at an online furniture shop that generates product descriptions. Last month the job used 50 million input tokens and 10 million output tokens on Claude Fable 5.1, and finance expects a newer model to cost more.

Claude Fable 5.2 has the lower price per token:

| USD per million tokens | Claude Fable 5.1 | Claude Fable 5.2 |
|---|---|---|
| Input | $10 | $8 |
| Output | $50 | $40 |

On Claude Fable 5.1, the shop's month comes to $500 for input and $500 for output, $1,000 in total. The same token counts on Claude Fable 5.2 come to $400 and $400, or $800. That comparison assumes equal token usage on both models. To get the lower rate, the developer changes the model from `claude-fable-5-1` to `claude-fable-5-2` after reviewing the four breaking changes: prefix check errors, thinking block compatibility, the computer use tool, and advisor pairing.